**Q: I assumed any organization with Claude API access could script RBAC group membership. We aren't a Claude Enterprise organization. Can we still call the RBAC group endpoints?**

No, that assumption doesn't hold. The RBAC Groups API is offered to Claude Enterprise organizations and to no others. The restriction covers the whole RBAC Groups API, including Add RBAC Group Member (`POST /v1/organizations/rbac_groups/{rbac_group_id}/members`), the call that adds a User to a group. An organization that is not on Claude Enterprise can't use it. Even for Claude Enterprise organizations there is one further limit: groups that an identity provider provisioned, with source type `"scim"`, can't have their membership modified via the API.